**Continue with Claude acts just like Use a different login**

You click **Continue with Claude**, then try **Use a different login**, and your server responds the same way. Start with the browser: an existing login to your product may send both choices straight to your permission screen, so log out and repeat. Next, inspect your authorization URL. If it sets its own `idp_hint`, Claude leaves out `idp_hint=claude`, and you should report that to Anthropic support. Last, confirm that your server code actually reads `idp_hint`. These checks apply to the beta feature sign-up from your connector.